A graduate student named Tomás uses Claude Code to clean up the analysis scripts for his ecology thesis. A labmate mentions that helper agents can now pick up a whole conversation instead of beginning with no knowledge of it. Tomás asks whether he has to switch something on before he can use this.

He does not, because subagent forking is on by default in Claude Code. Forking is the feature that lets a subagent start out knowing what has already been discussed. It applies to a subagent started with `subagent_type: "fork"`, which inherits the full conversation and its prompt cache rather than a blank context. With the default in place, a forked subagent in Tomás's session would begin with everything he had already explained about his scripts and field data.